**A connector tool that asks every time**

Beatriz coordinates projects and uses one of her company's claude.ai connectors from Claude Code. After an update, some of the connector's tools began asking her for approval on every single use, and she assumed that her earlier answers weren't being saved.

This was an intended change in Claude Code 2.1.341 (December 9, 2026). It concerned claude.ai connectors that an organization limits: in those connectors, tools without a setting of their own began asking before every use.

Two conditions produce what Beatriz saw. Her organization limits the connector, and the tools in question have no individual setting. When she raises the repeated prompts with her administrator, the useful detail to report is which tools ask, since those are likely the ones lacking a setting.